**AI fluency as an adoption barrier for small businesses**

AI fluency is the ability to understand and use AI well. That definition comes from Lina Ochman, Anthropic's Head of U.S. SMB, in her September 10, 2026 article "What 1,000 small business owners taught us about AI." She wrote that the Claude SMB Tour, a series of free half-day workshops for small business owners, showed her that fluency is a barrier to AI adoption.

Willingness was not the missing piece. Before launching Claude for Small Business, a Claude Cowork plugin that connects Claude to tools owners already use, Anthropic surveyed small business owners, and 81% said they were open to new AI tools. Their top pain point was that employees were unsure how or when to use them.

Ochman reported that the tour confirmed the finding. Many attendees used Claude chat every day but had not tried Cowork, skills or connectors. Others said that features arrive faster than they can track, and that training written for their own teams goes stale almost immediately. Quentin Durr, who left an 18-year banking career for the growth systems company he co-founded, described what the step beyond chat meant for him: "I've used AI models for years, but it wasn't until skills and connectors came along that I found real use cases in my actual work."

For many attendees, in Ochman's account, the hardest part was getting started with Claude Cowork. It is a new way of working that brings AI and agents into common small business tools such as Microsoft 365, PayPal and Intuit QuickBooks, and the learning curve is often steep. She called the impact near instant once owners had set it up and implemented a first workflow, such as a virtual chief-of-staff or payroll automation.